**Q: I'm building a shopping assistant on Claude and want it to remember customers between visits. When should those memories actually get saved?**

Anthropic's "A guide to the anatomy of effective commerce agents" (Ali Shazal and Matthew Koen, September 2, 2026) recommends writing long-term memory, meaning the facts that should survive across sessions, asynchronously. The agent talking to the customer doesn't do the saving. A second agent, running in a separate thread or process, reads the conversation at the end of each turn, or every few turns when a session runs long. It then creates, updates, or deletes facts in the memory store. That background agent keeps its own working context as the session goes on.